**Q: Never used Microsoft Foundry before. Walk me through what I have to decide when adding Claude Sonnet 5.6 there.**

The model ID on Foundry is `claude-sonnet-5-6`. When you deploy it, go through **Custom settings** and select a hosting option. That option is the decision that matters, because it sets where your prompts are processed.

**Hosted on Azure** is the default, and it comes with two limits. Some features aren't supported under it, and not every Azure subscription can use it. Before keeping the default, compare the features your code depends on with what **Hosted on Azure** supports, and check that your subscription is offered it.